Section 10.1.5 (Key Roles and Study Governance) of the FDA/NIH clinical protocol template in Anthropic's clinical-trial-protocol skill asks for a brief description of any study leadership committees and their roles, giving a Steering Committee, Executive Committee and Subcommittee as examples. Listing specific members is not necessary. It also asks for country-specific administrative requirements or functions that materially affect study conduct. The document the template calls the MOP should include a list of study team roles and responsibilities for those who conduct, manage or oversee the trial.